The editors of a true crime newsletter have tuned their summarizing prompts against Claude Opus 4.8. Their Java pipeline now runs on Claude Fable 5.2 (`claude-fable-5-2`), and they want any refused article to go to the model whose output they already reviewed, not to a default choice.

The Claude API's server-side refusal fallbacks, a beta feature, let the caller name the models. On the beta `MessageCreateParams.builder()` of the Claude Java SDK, use `.fallbacksOfFallbackParams(...)` in place of `.fallbacksDefault()`:

```java
.fallbacksOfFallbackParams(List.of(
    BetaFallbackParam.builder().model(Model.CLAUDE_OPUS_4_8).build()))
.addBeta(AnthropicBeta.SERVER_SIDE_FALLBACK_2026_07_01)
```

The list holds one `BetaFallbackParam` for each model. The `.addBeta(...)` call sends the beta header `server-side-fallback-2026-07-01`, which the `fallbacks` parameter travels with, and the request goes out through `client.beta().messages()`.